A script that once read an `Authorization` token from Claude Code's MCP command output now receives `[REDACTED]` in its place. The same is true for other secret header values and for secret environment values. This has been the behavior since Claude Code 2.1.346, which changed one command to hide such secrets: `claude mcp get`.